# Questions about the token endpoint of a Claude MCP connector

These answers are for developers whose MCP server is used as a connector in Claude on claude.ai or in the desktop app. The token endpoint, `/token`, is where the authorization server hands out tokens.

**My logs show that a token was issued. Why did Claude report "Authorization with the MCP server failed"?**
Timing may be the reason. Claude allows up to 10 seconds for the `/token` response. If not a single response byte arrives within that time, the flow fails, and a token that the server issues afterward does not rescue it.

**My handler is quick. Can latency still be the cause?**
Yes. What counts is end-to-end latency, so include any proxy or gateway that stands in front of the token handler when you measure.

**What should the authorization server return when a refresh token has expired?**
It should use error codes that comply with RFC 6749. Refresh failures are among the common causes of this authorization error.

**The request reaches `/token` promptly and is rejected. What else fails at that point?**
Missing PKCE support does. PKCE protects the authorization code exchange, and Claude includes a `code_challenge` with `code_challenge_method=S256` in all of its authorization requests. An authorization server that lacks S256 PKCE fails at the token endpoint.

**Is the token endpoint always to blame for this message?**
No. The message usually appears once the OAuth flow is underway, and its most common causes number six: an issuer mismatch, an audience mismatch, absent PKCE support, refresh failures, a slow token endpoint, and a server URL that redirects to a different host.